During a redeploy, the notification endpoint at a marina management company was down for a few minutes. Days later a boat owner asked why his berth reassignment was never confirmed. The agent had been waiting for approval the whole time.

Webhooks alone are not enough to monitor Claude Managed Agents (beta), because you can miss a delivery. The fix is a second check that does not depend on them: list your sessions on a schedule and look at the idle ones.

If the sessions use async tools, the sweep needs to be wider. A tool call can then wait for your answer while the session stays `running`, so the scheduled job should also check `running` sessions for waiting calls.